`user.tool_confirmation` can appear more than once for a single tool call in Claude Managed Agents. The async Python reference custom tool loop takes the first processed one as the decision, whoever sent it, and an allow ends an approval prompt that is still open. A merely queued confirmation is skipped, since the server can still drop it. The sender may be a script with an API key, a Claude API access token or a self-hosted worker's cloud credentials, so keep those away from scripts.

```python
if event.processed_at:
    seen.add(event.id)
elif event.type == "user.tool_confirmation":
    # This confirmation is only queued, and the server can still drop it.
    return
```